Permission policies in Claude Managed Agents are settings that decide how each of the agent's tool calls is handled. A call can be allowed, can wait for your approval, or can be checked by the server. The policies cover three kinds of tools: the agent's built-in tools, its MCP tools and its custom tools.